**Company context in the Common Room plugin**

The Common Room plugin sits in the partner-built folder of Anthropic's knowledge-work-plugins repository on GitHub. It connects Claude to Common Room's MCP server and equips it with ten skills for common rep workflows. Among its reference files is my-company-context.md, which deals with knowledge of the user's own company rather than the accounts being researched.

Three things make up this company context: what the company sells, its ideal customer profile (ICP), and its competitive positioning. The file's stated rationale is that some skills produce better output when they have this information, since account research, call prep and outreach can then be tailored to the user's specific product and value proposition.

Five ways of gathering the context appear in a numbered sequence:

1. Fetch the `Me` object.
2. Look up the company in Common Room.
3. Search the web.
4. Check the session context.
5. Ask the user once.

The file then assigns the context a job in four kinds of work. In the reasoning step of account research, findings are positioned relative to the user's ICP, in the pattern "This account fits your ICP because..." Call prep uses the context for talking points, which are framed around the value of the user's product instead of generic advice. Composing outreach involves what the file calls the value bridge, where the pitch is grounded in the user's specific product and positioning. For prospecting, ICP criteria serve as default filter suggestions when the user doesn't specify criteria.